**Design note: where features live on the Anthropic C# client**

Our C# service wraps the official Anthropic SDK. This note records where several features sit on the client and which of them are beta.

**Model lookup, non-beta.** The Models API sits at `client.Models`. We enumerate all available models by awaiting `client.Models.List()` and looping over `page.Paginate()` with `await foreach`, reading each item's `ID`. For one known model we call `await client.Models.Retrieve("claude-opus-5-6")`.

**Managed Agents, beta.** The SDK exposes Managed Agents under the beta branch of the client: `client.Beta.Agents`, `client.Beta.Sessions`, `client.Beta.Environments` and related namespaces. Agent, session and environment code therefore goes in our beta module.

**Refusal handler, beta, client level.** For platforms other than the Claude API and Claude Models on Google Cloud (Anthropic managed), refusal fallback (handing a declined request to another model) is set when that platform's client is built. The class is `BetaRefusalFallbackHandler` from `Anthropic.Helpers`, shown here on `AnthropicClient`:

```csharp
new AnthropicClient { Handlers = [new BetaRefusalFallbackHandler { Fallbacks = [new("claude-opus-4-8")] }] }
```

Each conversation gets its own state from `BetaFallbackState.Create()`, applied with `using (fallbackState.Use()) { ... }`.

**Response shape.** Our wrapper offers no prefill option, meaning a trailing `AssistantMessageParam`. Fable 5/5.1/5.2, Mythos 5/5.1/5.2, Opus 4.6+, Sonnet 4.6+ and Claude Haiku 5.5 answer it with a 400. Callers use structured outputs via `OutputConfig.Format`.